**`bin/hello-plugin`: adding an executable to a Claude Code plugin**

`bin/hello-plugin` is a minimal example of a plugin executable for Claude Code. Save this script in the `bin/` folder at the plugin root:

```bash
#!/bin/bash
echo "hello from my-plugin"
```

Mark it executable from the plugin directory:

```bash
chmod +x bin/hello-plugin
```

Then load the plugin and ask Claude to run `hello-plugin`. The Bash tool result shows what the script prints, here `hello from my-plugin`.